During live coding workshops, an instructor called Wale wants his students to see which tool Claude picks just before it runs, and he doesn't want to alter anything about the session.

A hook in a Claude Code mod can watch an event and leave it untouched. A hook is a function that Claude Code runs on a named event; to observe only, it does its work and then returns `next(e)`, which passes the unchanged event to the next handler. Wale registers one on `tool.call`:

```javascript
on('tool.call', async ($, e, next) => {
  $.ui.log('Claude is about to use ' + e.tool)
  return next(e)
})
```

Here `$` is the mods API and `e` is the event. Ahead of each tool run, the transcript shows a dim line that starts with the plugin's name. For a plugin named `my-mod`, it reads `my-mod: Claude is about to use Bash`.